**Q: Once lead-finder has my best and worst customers separated, what does it compare them on?**

The lead-finder skill in Anthropic's Small Business plugin compares the top and bottom quartiles, meaning the top 25% and bottom 25% of customers by value, across every dimension available. Its Ideal Customer Profile method lists six:

- Industry or trade
- Company size: employees, locations, revenue band
- Geography: distance from the owner, urban or rural
- How they arrived: referral, search, ads, walk-in
- What they bought first
- Season or month they arrived

The aim is to find the dimensions on which the two groups genuinely differ, since those are the useful findings for a profile describing the business's best customers.